**Why pasting raw input into a template goes wrong**

A fragment such as `{"city": "Par` contains quote characters of its own. Pasted directly between the quotes of a hand-written JSON template, they remain unescaped, and the error report meant for Claude is itself malformed. A JSON library avoids this by escaping quotes and other special characters correctly, in whatever language the application uses. For that reason, Claude API applications that return unparseable input from fine-grained tool streaming should let the library serialize the object, and should not concatenate strings, when producing the `INVALID_JSON` wrapper.